**Q: Full legal review of a launch from a ticket. Which command in product-legal?**

Use `/product-legal:launch-review [PRD or ticket]` in the Product Counsel Plugin from Anthropic's claude-for-legal repository. The argument is either a PRD or a ticket, for example:

```
/product-legal:launch-review PROJ-1234
```

The command runs a full launch review against your company's framework. It goes category by category, is calibrated to your company through the risk calibration table built during setup, and comes back with action items. Like every output of the plugin, the review is a draft for an attorney to check.